Claude Security's beta plugin for Claude Code does more than find and verify vulnerabilities: it can also draft fixes. Those fixes take the form of patch files. According to Anthropic's changelog entry of Jul 22, 2026, the user reviews the patch files and applies them personally, so that step stays with the person running the scan.